`evaluate_db_advanced` is the Python function that measures hybrid search (semantic plus BM25 keyword search) in the Claude Cookbook guide "Enhancing RAG with contextual retrieval" (September 13, 2024). It loads the JSONL evaluation set at `original_jsonl_path`, builds the Elasticsearch BM25 index from the `ContextualVectorDB` passed as `db`, and returns a dict mapping each k to its results and source breakdown. When `k_values` is `None`, it uses `[5, 10, 20]`.

```python
def evaluate_db_advanced(
    db: ContextualVectorDB,
    original_jsonl_path: str,
    k_values: list[int] = None,
    db_name: str = "Hybrid Search",
):
```